**Is the version header required when renaming an RBAC Group?**

*I've used the Claude API for a while and I'm wiring up the group rename call. Is `anthropic-version` mandatory here, and what value would I send?*

On the Update RBAC Group endpoint (`POST /v1/organizations/rbac_groups/{rbac_group_id}`, in the beta organization API), `anthropic-version` is an optional string header. Anthropic's curl example for this endpoint does include it, with this value:

```bash
-H 'anthropic-version: 2026-10-21'
```

The call itself updates an RBAC Group's name. It is open to Claude Enterprise organizations only, and groups provisioned by an identity provider, which have source type `"scim"`, cannot be modified with it.